After several merged pull requests to a Model Context Protocol (MCP) SDK, Dele has sponsors willing to back him. His draft plan is to message a few maintainers privately and hope for repository access by Friday.

The route laid out in SEP-2148, the MCP Contributor Ladder (a Specification Enhancement Proposal created 2026-01-15, Final status), has four steps:

1. Nomination: Dele or a sponsor opens an issue using the nomination template, with links to contributions that demonstrate the requirements and with sponsor confirmations.
2. Community review: the community has a 7-day period to give input.
3. Decision: the approving authority for the role reviews the case and decides.
4. Onboarding: the new role-holder receives appropriate access and onboarding.

Access comes in the last step, after the 7 days of review and the decision, so Dele should plan for more than his Friday deadline.